**Sensitive or regulated data in a spreadsheet model: is Claude for Excel OK to use?**

Only with proper controls in place. Among its current limitations, the Claude for Excel add-in is not recommended for models that contain highly sensitive or regulated data when those controls are missing. It helps to know where the content goes. When you sign in with a Claude account and connect directly to Anthropic, the add-in sends your conversations to Anthropic, including what Claude reads from the workbook and any files you attach. On Enterprise plans, an organization can also block Microsoft Purview sensitivity labels, so that Claude does not work with workbooks carrying a blocked label.